Nothing goes out without a clear preview and the user's confirmation, according to the listing of a Claude connector that sends QuickBooks invoices, estimates, payment links and reminders. Beyond sending, the same connector creates, updates, duplicates and schedules invoices and estimates, generates payment links and reminders, and adds customers and products. It is named "[Retiring] Intuit QuickBooks", and its removal from the directory is set for Dec 22, 2026.